An on-call engineer, Lars, sees that a teammate's Terraform destroy of the company's Anthropic-connected bucket record was refused overnight. He would like to assume that a refused delete changed nothing.

That assumption is unsafe for one status. The record is External Storage, `anthropic_beta_external_storage` in the Anthropic Terraform provider (public beta). On storage in the `draining` status, a refused delete can start a removal that cannot be undone. When that has happened, `status.draining.removal_started` is true, the storage can't be attached, and another destroy finishes the removal.

Lars can read the flag through the data source:

```hcl
data "anthropic_beta_external_storage" "main" {
  external_storage_id = "estrg_..."
}
```

If `status.draining.removal_started` comes back true, the removal has begun and can't be reversed, and running the destroy again completes it.